**Accounts that must export early in a Claude Enterprise domain claim**

Most users whose Claude account closes under an Enterprise domain claim can get their data afterward through a link sent by email. Two account types can't, so their export has to be finished, and the file downloaded, ahead of selecting "Start fresh" or reaching the deadline. If exporting fails, Support needs to hear about it within that same window. The export lives at Settings > Privacy for FERPA-covered accounts and at Organization settings > Data and privacy for Claude for Teachers, the two types that get no link.